**Two teams wrote opposite rules for one channel**

The broadcast crew and the infrastructure crew of an esports league both configure Claude for the match-day channel. One crew permitted a streaming vendor's host and the other forbade it. The workspace has its own rule permitting that host too. A developer is asked which one counts.

These rules are domain entries in Claude Tag Bundles, which are attached to channels or workspaces. When several entries or credentials match a single request, an order of precedence settles it in two steps:

1. A channel's Bundles rank ahead of its workspace's Bundles.
2. Among matches at the same level, a block entry wins.

Here both crews' Bundles are attached to the channel, so they outrank the workspace's allow entry. Between the two, the block entry wins and the request is refused. Domain entries are managed through the Claude Tag API, in beta and available only to Claude Enterprise organizations.